Chatting with an AI saves a scientist time only during the moments the scientist is present, because each step has to be directed by hand. The alternative is to delegate an entire workflow and then check whether its result is trustworthy. Claude Academy's beta course AI Fluency for Scientists calls this working agentically and teaches it under the title "Learn to work agentically."